# How to prepare a host for the claude-quickstarts OpenShell demo

These steps ready a machine to run Claude Managed Agents sessions in NVIDIA OpenShell sandboxes, using the demo in `managed-agents/self-hosted-sandboxes/openshell` of anthropics/claude-quickstarts.

**1. Check the platform.** The demo's README lists two: Linux 6.2 or later with the Landlock kernel feature enabled, and Apple silicon Macs through Docker Desktop, with host networking on and Enhanced Container Isolation off.

**2. Gather the tools.** You need Docker 28 or later, `jq` 1.6 or later, and version 2.0 or later of the `ant` CLI (`brew install anthropics/tap/ant`). Run `ant auth login` once, or export `ANTHROPIC_API_KEY` in your shell.

**3. Install OpenShell 0.1.2.** This is the release the demo was tested with; the 0.0.x releases have a different CLI.

```sh
curl -LsSf https://raw.githubusercontent.com/NVIDIA/OpenShell/v0.1.2/install.sh | OPENSHELL_VERSION=v0.1.2 sh
openshell status     # expect "Status: Connected"
```

The installer adds a system package, using `sudo` on Linux and Homebrew on macOS. It also starts the gateway, a local service that creates sandboxes and keeps their policies and logs.

**4. Create the resources.** From the demo's directory, run this once:

```sh
ant apply .
cp .env.example .env
```

The first command creates the agent and the self-hosted environment, which is the queue your host will claim sessions from.

**5. Add the environment key.** In the Console, go to Environments, open the new environment, and mint a key under Keys. Uncomment `ANTHROPIC_ENVIRONMENT_KEY=` in `.env` and set it to that key.

**6. Start polling.** Run `./start.sh` and leave it running. It builds the image first and then polls the environment for sessions.